**Requiring confirmation before a Bedrock agent's custom tool call**

To make the server request a `user.tool_confirmation` before a custom tool call goes ahead, choose `always_ask`. If calls should pass without that step, `always_allow` fits. A third option, `auto`, has the server weigh calls one at a time, with three possible outcomes: allowing, asking or refusing. In Claude Managed Agents on Amazon Bedrock (beta), where a custom tool is one executed by the API client, this choice is made in the tool's `permission_policy`.